`explain-etsy-bill` is one of the five skills in the Product Pricing for Etsy plugin, which is listed in the Claude marketplace. It explains the fees and charges that appear on an Etsy payment account or monthly statement, adds them up by type, and shows what is left. The skill is meant for cases where a seller asks why Etsy charged them or what a fee line means.